The head of sales at a software company recently bought by a private equity firm has been asked to list every realistic way to grow the top line, and her draft only mentions hiring more reps. The value-creation-plan skill in Anthropic's anthropics/financial-services repository, part of the private-equity plugin, gives Claude five revenue growth levers to work through. Organic growth means price increases, volume growth and market expansion. Cross-sell or upsell means new products sold to existing customers. New market entry covers geographic expansion, new verticals and new channels. Sales force effectiveness covers hiring reps, improving conversion and shortening the cycle, so her idea is one part of one lever. M&A add-ons are bolt-on acquisitions that add revenue and capabilities. The skill maps these levers to an EBITDA bridge, the walk from current to target EBITDA, over the hold period.